Quality, the second wait and cost each hold a veto over a fast Claude API setup. In a measured latency search, a model, effort and thinking configuration is judged together with the changes it has switched on: it has to clear the quality bar under the search's written rule, respect any limit set on a second wait beside the chosen one, and cost no more per task than the user's limit. A configuration meeting all three conditions is termed eligible, and only then can it become a result.